**Q: I used my Claude account to sign in to a note-taking app and no longer want the two linked. Do I have to email the developer?**

No, you can end the link yourself on claude.ai. Open **Settings > Account**, find **External apps you signed in to with Claude**, and unlink the app there. That ends your Sign in with Claude (beta) connection with the app. Its refresh token stops working at once, its access token stops within a few minutes, and its ID token stays valid until it expires, 10 minutes after issue. An unlink can't be undone. To link the app again, you sign in and approve offline access, the permission that lets an app keep its access, and that creates a new connection.